`enforced_spend_limit_reached` is an error code that the Claude Messages API places in `error.details.error_code`. It marks a 429 response as caused by the organization reaching its usage tier's monthly spend cap. The code matters because per-minute rate limits produce the same HTTP status. A 429 carrying this value has no `retry-after` header, and resending the request fails until access resumes.